An event invitation has a day, a link, and a room code, and a Claude structured outputs schema can give each string a shape:

```json
{
  "type": "object",
  "properties": {
    "day": { "type": "string", "format": "date" },
    "link": { "type": "string", "format": "uri" },
    "room": { "type": "string", "pattern": "^[A-C]\\d\\d$" }
  },
  "required": ["day", "link", "room"],
  "additionalProperties": false
}
```

Besides `date` and `uri`, the supported formats are `uuid`, `email`, `hostname`, `ipv4`, `ipv6`, `time`, `date-time`, and `duration`. When none of the ten fits, as with the room code, write a simple regex in `pattern`. Claude 5.5 and earlier models differ in some rules.